Management at an auction house has said only that the lot-description writer will "use Claude through AWS." The Go developer spots a package named `aws` in the Anthropic Go SDK and nearly imports it, reasoning that anything on Amazon's cloud must go there.

Two different offerings are involved, and the SDK gives each one its own package. Amazon Bedrock is served by `github.com/anthropics/anthropic-sdk-go/v2/bedrock`. Claude Platform on AWS is served by `github.com/anthropics/anthropic-sdk-go/v2/aws`, and that support is available in beta. The `aws` package is therefore correct only if the auction house means Claude Platform on AWS.

```go
// Amazon Bedrock
import "github.com/anthropics/anthropic-sdk-go/v2/bedrock"

// Claude Platform on AWS (beta)
import anthropicaws "github.com/anthropics/anthropic-sdk-go/v2/aws"
```

The developer confirms which offering was chosen and keeps the matching import. The `anthropicaws` alias avoids a name collision with `github.com/aws/aws-sdk-go-v2/aws` when both are imported.